A non-lawyer who has not yet shown an offer to an attorney gets a summary to take to one. It lists what could go wrong (misclassification liability, unenforceable non-compete, missing required notice, conflicting at-will language) and questions to ask, along with the candidate, role, jurisdiction, classification call, covenant enforceability analysis, jurisdiction-specific requirements and unresolved points. Anyone who needs a referral is directed to a professional regulator, for example a US state bar or, in England & Wales, the SRA/Bar Standards Board. The hiring-review skill in Anthropic's employment-legal plugin (claude-for-legal) supplies this brief.